Plugins connect Claude to apps and tools. In chat, Claude can suggest a relevant plugin at the moment a user needs one, for example a research database for citing sources. A user who is new to that product often needs an account before using it. Sign in with Claude, which Anthropic announced in beta on December 16, 2026, lets the user create that account with their Claude account.